**Q: Does denying a claude.ai connector in Claude Code also cover cloud sessions, or just the other kinds?**

It covers cloud sessions as of Claude Code 2.1.328 (November 19, 2026). That release changed `deniedMcpServers`, the list of denied MCP servers, so that entries naming a claude.ai connector apply to that connector in cloud sessions and in self-hosted runner sessions too.

The change concerns entries of this form, where `<name>` stands for the connector:

```
claude.ai <name>
```

If you already have entries written that way in `deniedMcpServers`, expect the named connectors to be denied in those two session types on 2.1.328 and later as well.